**Q: We applied the HIPAA configuration in Claude Enterprise. I figure anything still working in Claude Code or Cowork must be fine for PHI, since the rest got switched off. Correct?**

No, that assumption is wrong. The HIPAA configuration brings Claude Code (local mode) and Cowork (local mode) under your Business Associate Agreement (BAA), but a feature can remain available to members and still fall outside the BAA. The Claude Code extensions for VS Code and JetBrains are one example.

Anthropic's tables give each feature two columns: "Availability" tells you whether members can use it, and "Coverage under your BAA" tells you whether the BAA applies. Check both, and process protected health information (PHI) only with a feature marked Covered.